Scheduled shortcuts and the classic side panel are the parts of Claude in Chrome that run on the user's machine and create local sessions in the Compliance API. Other conversations from the product may be a chat or a remote session, so a Claude Enterprise reviewer should not treat the local list as the whole picture. The local records, covered in beta, have their `product_surface` field, which names the product, set to `claude_in_chrome`.